**I've created or matched the account for a first-time Claude sign-in. Does Anthropic log the user in to my site now, or is there more to do?**

Two actions remain, and both are yours. Store the ID token's `sub` claim, the value you look accounts up by on later sign-ins, on the account that you created or matched. Then start your own session for the user. One warning applies: a browser that is logged in to an account is not, on its own, a reason to store the `sub` there. A logged-in user adding Claude to their account is a separate case, which starts from a form rather than a link. Sign in with Claude is a Beta Service, so its behavior can change.